An investment committee member flips through a draft deck in the minutes before a meeting. The headings name topics without saying what was found, the warning signs are vague, and a row of rating dots gives no number.

The design standard of the competitive-analysis skill in Anthropic's anthropics/financial-services repository sets four rules for Claude that address this. Slide titles are insights, not labels: "Scale leaders pulling away from niche players" instead of "Competitive Analysis." Signposts are quantified: "Margin below 40%" instead of "margins decline." Ratings show the actual figure beside the dots, as in "●●● $160B" rather than "●●●" alone. Charts are real chart objects, not text tables dressed up to look like charts. A deck built this way lets the committee member read findings and thresholds directly from the slide.